Noor is building an activity view for her team's research agent. It should separate calls her own code must run from calls such as web lookups, and group related calls by family. Her current approach guesses from the name of each call.

The block `type` in a beta Claude Messages API (`POST /v1/messages`) response draws that line. A `tool_use` block has `id`, `name`, `input`, an optional `caller`, and an optional `toolset_name`. For a call to a member of a toolset, `toolset_name` gives the toolset family; it is a string or null, 1 to 64 characters long, matching `^[a-zA-Z0-9_-]+$`.

Calls to server tools such as `advisor`, `web_search` or `web_fetch` appear as `server_tool_use` blocks, with `id`, `name`, `input` and an optional `caller`. Noor splits on `type`, then groups `tool_use` blocks by `toolset_name` when it is present.